Mei built a dashboard that shows whether last night's automated code review passed. Her script hunts through the agent's paragraphs with regular expressions, looking for words like "fine" or "problem", and she wants something a program can read directly.

The Claude Agent SDK for Python can return a reply that matches a JSON schema. The Claude Cookbook's scheduled repository reviewer requests it with `output_format` in `ClaudeAgentOptions`:

```python
options = ClaudeAgentOptions(
    output_format={"type": "json_schema", "schema": schema},
)
```

Here `schema` is a Python dictionary holding the JSON schema. The reviewer's first-run schema requires `review_id`, `verdict` and `findings`, and its follow-up schema also requires `previous_review_id`, `previous_finding_ids` and `resolved`. The reply arrives already validated against the schema, in the `structured_output` field of the final `ResultMessage`. A `StructuredOutput` entry appears among the tools in the run summaries. It comes from `output_format` rather than `allowed_tools`, and it only carries the reply.